**The line Claude Code writes about a mod problem**

Claude Code records trouble with a mod as a single line that names the mod. Cases that produce this line include a code error that prevents the mod from loading, a hook that was skipped, and a refusal by another mod. The line has three possible destinations: the transcript, the debug log, or stderr. Which one receives it depends on the type of session that was running the mod.